To let a sampled model look up the weather, an MCP (Model Context Protocol) server describes the tool by giving it a `name`, a `description` and an `inputSchema` that requires a `city` string. The definition goes into `tools` within the params of `sampling/createMessage`, the request asking the client for LLM output, which SEP-2577 deprecates from version 2026-07-28. Without a declared `ClientCapabilities.sampling.tools` capability, the client MUST answer with an error.

```json
{
  "messages": [{"role": "user", "content": {"type": "text", "text": "What's the weather like in Paris and London?"}}],
  "tools": [{"name": "get_weather", "description": "Get current weather for a city", "inputSchema": {"type": "object", "properties": {"city": {"type": "string"}}, "required": ["city"]}}],
  "toolChoice": {"mode": "auto"},
  "maxTokens": 1000
}
```